**Claude Code plugin manifest "was not read", reason ends in `EACCES`. Fix?**

Restore your execute permission on every directory that leads to the manifest, the plugin's `.claude-plugin/plugin.json` file. Work in two passes. First check the directories above the manifest. Then follow each symlink you reach along the way and check the directories leading to wherever it points, since those count too.

Until Claude Code can confirm the manifest is inside the plugin (or inside the marketplace, for a plugin in a local marketplace), it shows `Plugin not loaded: its manifest ... was not read` in the `/plugin` **Errors** tab and loads nothing from that plugin. Other codes have other causes: `ELOOP` indicates a looping symlink, and `EIO` or `ESTALE` a broken or stale network mount.